A member of a Claude Enterprise organization might leave an RBAC (role-based access control) group in the middle of a month and keep working afterward. When a Claude API request to `GET /v1/organizations/analytics/users` (List User Activity, beta, `read:analytics` key) is scoped with `filter[]=rbac_group_id:{id}`, the member's reported last active day is the final one spent active inside that group, in line with the other metrics on the row. The general rule is that on any filtered request only matching days count toward `last_activity_date`. Organizations without last-activity reporting enabled do not receive that field.